Priya maintains a booking application written in Ruby and does most of her work in Claude Code. She wishes the tool had a real understanding of her project's classes and methods, the kind an editor gets from a language server, which is a program that supplies code intelligence such as definitions and diagnostics for one programming language.

The Ruby LSP plugin in the Claude marketplace addresses this. Its listing describes it as a "Ruby language server for code intelligence and analysis." The plugin integrates the Ruby Language Server into Claude Code and gives it code intelligence and analysis for Ruby projects. It is built on Shopify's open-source Ruby LSP implementation. To get it, Priya installs the plugin, checks that Ruby 3.0+ is available, and installs the server with `gem install ruby-lsp`.